**Three agent problems, one prompt update?**

*Testing Claude Fable 5.2, I spotted early stopping, silent stretches and too many subagents. I've drafted a fix for each. Ship them together to save time?*

Introduce them separately. For each behavior you observed, add its prompt text or follow its advice, then measure two things on your own tasks: the effect of the change and its token cost. Only then move to the next fix. With three edits at once, you couldn't tell which one helped or which one raised token use. Try each change in new conversations only. On Claude Fable 5.2, resuming a stored conversation after changing `system`, `tools` or an earlier message can fail the prefix check and return a 400 error.